# Support thread: a currency agent's history fails review before a Claude trial

**Question.** Our Python agent converts currencies with a lookup function, and its stored turns come from two generations of OpenAI code. Which parts survive when we evaluate it on Claude through the OpenAI SDK compatibility layer?

**Answer.** Start with the messages that return results. The newer kind uses the `tool` role:

```python
{"role": "tool", "tool_call_id": call_id, "content": "1 EUR = 1.08 USD"}
```

Here `call_id` identifies the call being answered. Both `tool_call_id` and `content` are fully supported, and `content` can be a string or an array of `text` parts. A `name` on this role is ignored. The older kind uses the `function` role:

```python
{"role": "function", "name": "get_rate", "content": "1 EUR = 1.08 USD"}
```

This role takes string `content`, and `name` is required even though the layer ignores its value. A cleanup script that strips `name` from every message would therefore remove a required field.

The `assistant` turns that requested the lookups are fine in either form, since `tool_calls` and `function_call` are both fully supported, as are string content and `text` parts. Any `refusal` field, `audio` field or `refusal` content part on those turns is ignored.

For definitions, `tools[n].function` and `functions[n]` each support `name`, `description` and `parameters`, while `strict` is ignored on both. OpenAI has deprecated `functions` in favor of `tools`.

Check one request setting last. If the agent forces its lookup with `tool_choice` set to `"required"` or a named function, some Claude models answer with a 400 error, and `"auto"` is the value for those models. `parallel_tool_calls` needs no change.